**Exact message shape for telling Claude a tool crashed?**

Send a `user` message to the Claude Messages API with a `tool_result` block. Copy the `id` of Claude's `tool_use` block into `tool_use_id`, put the error message in `content`, and add `"is_error": true`:

```json
{
  "role": "user",
  "content": [
    {
      "type": "tool_result",
      "tool_use_id": "toolu_01A09q90qw90lq917835lq9",
      "content": "ConnectionError: the weather service API is not available (HTTP 500)",
      "is_error": true
    }
  ]
}
```

This goes in a new request, following an `assistant` message that contains the previous response's `content` unchanged, just as a successful result does.